A university robotics lab reaches its parts-inventory MCP server with an address that embeds a login, `https://lab:pass@mcp.example.com/mcp`. A graduate student wants a restocking agent to call the server as itself and pastes that address in.

Workload authorization grants in Claude Managed Agents (beta, available by request) provide that identity through a `wag` credential, but its `mcp_server_url` field has format rules. The value is the server's `https` URL as declared on the agent, at most 2,047 characters long. It must use the default port and a public ASCII hostname without a trailing dot, and it can't contain a username or password. Routing through an MCP tunnel is no alternative, because the URL can't point to one.

The acceptable form is `https://mcp.example.com/mcp`. The student should settle the address first, since changing it later means replacing the credential.